**What happens if I add an already-revoked token to a Claude Tag Bundle? I'd expect the API to bounce it.**

Don't count on that. When you create a credential on a Claude Tag Bundle, the Claude Tag API doesn't try the secret against the outside service, so it has no check that would find a revoked token. Getting a credential object back tells you that the credential was added, not that the service accepts it.

To find out, wait about a minute. Then go to a Slack channel where the Bundle is attached and ask Claude to use the service, for example to look something up in your billing API. The Claude Tag API is in beta and available only to Claude Enterprise organizations.